**Paying for the whole tax guide on a question about opening hours**

A bookkeeping app puts its entire expense-categorization guide, with appendices, at the start of every conversation with Claude. Most users ask something that touches one appendix or none.

Agent Skills address this through progressive disclosure, which their filesystem-based architecture makes possible: Claude loads information in stages as needed rather than consuming context upfront. A Skill can contain three types of content, each loaded at a different time:

1. **Metadata** (`name` and `description`) is always loaded at startup.
2. **Instructions** in the `SKILL.md` body load when the Skill is triggered.
3. **Resources and code** load as needed. Reference files enter context when read, and for scripts only the output does.

The developer moves the core guide into `SKILL.md` and each appendix into its own bundled file, so an appendix costs no tokens until it is accessed.